Founders nearing enterprise contracts or international markets may be getting ready for an independent security assessment. According to Anthropic's Founder's Playbook, the Launch stage, when compliance work gets built into the development cycle, is also the time when those founders can get help with that preparation. The help comes from scanning their codebase for vulnerabilities and compliance gaps with the Claude Code security scan.